**The script is in the repo, but it isn't found**

Bogdan keeps a token script in his project and referred to it as `./scripts/token.sh` when setting up authenticated plugin downloads in Claude Code. It works when he runs it by hand from the project root, but not when Claude Code runs it.

The cause is the working directory. Claude Code runs a `headersHelper` command (v2.1.238 or later), on a marketplace `url` source or a plugin entry alike, from its configuration directory: `~/.claude`, or `CLAUDE_CONFIG_DIR`. A relative path is therefore looked up under that directory and not under the user's project.

Bogdan fixes it with an absolute path, though a command on `PATH` would work too:

```json
"headersHelper": "/opt/bin/mint-registry-token.sh"
```

He should also write the command for the right shell. Claude Code runs it through `sh`, except on Windows, where it uses `cmd.exe`.